When several engineers click the same link in a shared runbook, each gets a Claude Code session on their own computer rather than on the system that hosts the page. Claude Code deep links (`claude-cli://` URLs) work this way in every case: the link may be stored in any location, while the launched session is local to the machine where the click happened.